# Troubleshooting: MCP Enterprise-Managed Authorization Is Not Taking Effect

**Symptom.** An organization expects its employees to reach Model Context Protocol (MCP) servers through the company identity provider (IdP), but the MCP client is not using that route.

**Background.** Access through the IdP is the job of Enterprise-Managed Authorization, an official MCP extension that supplies centralized access control via enterprise identity providers. It is an addition to the core MCP specification, and client and server negotiate its use.

**Check 1: Does the client support the extension?** Support for authorization extensions varies among MCP clients. Enterprise-Managed Authorization needs explicit client support and is never active by default. The same rule applies to the other authorization extension, OAuth Client Credentials.

**Check 2: Is the client declaring support?** Inspect an outgoing request. Inside its `_meta`, find `io.modelcontextprotocol/clientCapabilities` and look at the `extensions` field. Under standard MCP extension negotiation, this field is where a client declares its extensions, and the capabilities are sent in each request.

**Check 3: Is the server advertising support?** A server lists its extensions in the capabilities that `server/discover` returns. Call it and look for the extension in the result.

**Check 4: Does the implementation match the specification?** Compare the client's and the server's behavior with the written specification. Both Enterprise-Managed Authorization and OAuth Client Credentials are specified in the `specification/stable` directory of the `modelcontextprotocol/ext-auth` repository:

```
https://github.com/modelcontextprotocol/ext-auth/tree/main/specification/stable
```